**Decision guide: web tools and paused calls in Managed Agents**

Two choices come up when a Claude Managed Agents agent is given the agent toolset: whether it may reach the web, and how the application replies when a tool call waits for approval. The code here uses beta types from the Anthropic Go SDK.

*Should `web_fetch` and `web_search` be on?* The test is the job as described.

| Job description | Web tools |
|---|---|
| Needs the web, such as looking up pages online | `enabled` true |
| General-purpose assistant | off |
| Open-ended job | off |

A vague job does not qualify just because the web might prove handy at some point. The tools stay off, and the person who owns the agent is told how to turn them on. In Go the off state is written in the `Configs` field of `anthropic.BetaManagedAgentsAgentToolset20260401Params`:

```go
Configs: []anthropic.BetaManagedAgentsAgentToolConfigParamsUnion{
    {OfWebFetch: &anthropic.BetaManagedAgentsWebFetchToolConfigParams{Enabled: anthropic.Bool(false)}},
    {OfWebSearch: &anthropic.BetaManagedAgentsWebSearchToolConfigParams{Enabled: anthropic.Bool(false)}},
},
```

Changing a flag to `anthropic.Bool(true)` enables that tool.

*What should a paused call be told?* Under the `auto` permission policy (Go SDK 1.72.0 and later), some tool calls may pause until the application responds. The response, `allow` or `deny`, comes from the loop that consumes the session's event stream.

- When a person is watching the run, that person can decide on the call.
- When the run is unattended, the reply is `deny`.
- In no case should the loop send `allow` to every paused call.